**Is there an official-looking way to get Sumo Logic into Claude Code, or would I be installing some random third-party thing?**

There is a Sumo Logic plugin listed in the Claude plugin marketplace, at claude.com/marketplace/plugins/sumologic-mcp, and the listing carries the "Anthropic verified" mark. The listing describes it as "Sumo Logic observability for Claude Code." In other words, the plugin's purpose is to bring Sumo Logic's observability into Claude Code, and it does this by using the Sumo Logic MCP server. To find the right entry, look for the plugin named Sumo Logic, whose marketplace identifier in the URL is `sumologic-mcp`.